**If Anthropic ships a new API capability on Tuesday, when can I call it through Claude Platform on AWS, and why should I believe that?**

As a rule, on Tuesday. Claude Platform on AWS matches the first-party Claude API surface with same-day parity. The reason is structural: Anthropic operates the service itself, while AWS supplies the SigV4 authentication, IAM access control and Marketplace billing around it.

Parity is not absolute, though. Some per-feature exceptions exist, so confirm availability on Claude Platform on AWS for any specific feature before you commit to it. Don't base your expectations on Amazon Bedrock, which is a separate service that AWS runs, with release schedules that vary and a subset of features.